**`kubectl logs` filter for the file store result**

This `kubectl` command prints the outcome of the file store test on a Kubernetes deployment of self-hosted Claude Managed Agents. The file store holds file contents for the preview Files API. Run the command once your server values change has been applied:

```bash
kubectl -n cma-server logs -l anthropic.com/role=server --tail=-1 | grep 'file store'
```

Look for either `the file store works: the server wrote, read and deleted an object` or `the file store failed its check`. When neither line is printed, read the logs to verify that the server started.